Road weather has two tools devoted to it in a Claude marketplace plugin: `xweather_get_roadweather`, and a second whose name adds routes, `xweather_get_roadweather_routes`. Maps have one, called `xweather_get_raster_maps`. These three sit beside tools for current, forecast, historical and tropical weather, and the plugin that offers them all is Vaisala Xweather.